# Briefing: Custom Media, Streaming, Sharing and Phone in the Zoom Video SDK for Linux

**Scope.** This briefing covers how the Zoom Video SDK for Linux (C++) exposes media and session features, according to the Linux API reference in the partner-built Zoom plugin.

**Custom media is set at join time.** `ZoomVideoSDKSessionContext`, the struct used to join a session, has four pointers for it:

```cpp
IZoomVideoSDKVideoSource* externalVideoSource;
IZoomVideoSDKVirtualAudioMic* virtualAudioMic;
IZoomVideoSDKVirtualAudioSpeaker* virtualAudioSpeaker;
IZoomVideoSDKVideoSourcePreProcessor* preProcessor;
```

**Features come from helpers.** The main interface `IZoomVideoSDK` returns a helper object per feature. Streaming has two getters, `getLiveStreamHelper()` and `getIncomingLiveStreamHelper()`. Sharing uses `getShareHelper()` and phone uses `getPhoneHelper()`. The other ten are `getAudioHelper()`, `getVideoHelper()`, `getUserHelper()`, `getRecordingHelper()`, `getChatHelper()`, `getCmdChannel()`, `getLiveTranscriptionHelper()`, `getCRCHelper()`, `getWhiteboardHelper()` and `getSubSessionHelper()`.

**Live streaming.** Three strings in `ZoomVideoSDKLiveStreamParams` configure it: `streamUrl`, which is the RTMP URL, `streamKey` and `broadcastUrl`. The struct for a streaming join context is spelled `ZoomVideoSDKSteamingJoinContext`.

**Sharing.** `ZoomVideoSDKShareOption` consists of the bool fields `isWithDeviceAudio` and `isOptimizeForSharedVideo`.

**Phone.** `InvitePhoneUserInfo` describes a phone user with `countryCode`, `phoneNumber` and `displayName`.

**File transfer.** Progress is reported in a struct with two sizes and a float percentage:

```cpp
struct FileTransferProgress {
    unsigned long long transferredSize;
    unsigned long long totalSize;
    float percentage;
};
```